**The stated limits of an infringement triage**

The infringement-triage skill, part of the ip-legal (IP Counsel) plugin in Anthropic's claude-for-legal repository, directs Claude to walk through the legal factors of a possible trademark, copyright, patent or trade secret dispute and to flag which way each one cuts. The skill also declares what it leaves to others.

The first limit concerns the ultimate question. The skill does not conclude infringement or non-infringement, ever, and it describes this as "The loudest guardrail."

A second limit covers specialist work. By its own statement, the triage is no substitute for survey evidence, for damages experts or for claim construction.

Geography sets a third boundary. Each triage has a jurisdiction scope, and defenses specific to jurisdictions outside that scope are not evaluated. When the facts cross borders, Claude is told to raise a flag that foreign-law analysis is required.

Fair use, one of the factors walked in copyright mode, is the fourth. The skill does not decide it as a matter of law. Its reasoning is that fair use is fact-intensive and is reserved for the attorney and, ultimately, for the court.

These limits do not translate into cautious wording throughout the memo. The prescribed tone is factor-by-factor and flag-by-flag, with no hedging prose. A guardrail at the top of the memo announces that it is a triage and not a finding, and the skill assigns the scope work to that guardrail so that the analysis can do the analysis. The stated aim is a lawyer who finishes reading and knows exactly which factors are flagged, which defenses apply, and what must happen next to either assert or stand down.